Hosting is the first thing to check when a Foundry resource serves several end customers and each one's Claude requests should be traceable to a user profile, the record of a registered customer. Only deployments hosted on Anthropic qualify. For those, register the customers in a Claude API organization, link the organization holding the Foundry resource to it, and begin sending profile IDs after the link exists. Those steps make up end-customer attribution on Microsoft Foundry.